**Product manual stops mid-chapter; I'd rather not regenerate it**

*Claude wrote most of a manual through the Messages API, then ended with `stop_reason: "max_tokens"`. Can it finish the job from there? I use Python.*

Yes. That value means the response hit your `max_tokens` limit. Send a follow-up with three messages: the original prompt, the text collected so far as an assistant turn, and a request to go on.

```python
messages = [
    {"role": "user", "content": prompt},
    {"role": "assistant", "content": full_response},
    {"role": "user", "content": "Please continue from where you left off."},
]
```

Add each reply's text to `full_response` and repeat until `stop_reason` is no longer `max_tokens`. Bound the attempts, for example to 3 with `max_tokens=4096` each. If the request enables Resumable Messages (beta), this method can lose text, so resume the turn instead.